Researchers who have work in Anthropic's separate desktop app for science can bring it into Claude by going to claude.ai/move-claude-science. The move is needed because that app, the standalone Claude Science desktop app, has closed. Its scientific research tools now live inside Claude as Claude Science, a beta feature that a user turns on in Claude on a Pro, Max, Ultra, Team or Enterprise plan.